Stop in Claude Desktop's Code sessions gained a wider reach in v19.9903.1, released on 2026-12-10. From that version, using Stop also ended background agents' use of the person's apps. The same release added a Stop button that is displayed for as long as background agents are using those apps.